**Q: How should I write a pattern to exclude `packages/web` in `claudeMdExcludes`? Just `packages/web/**`?**

Add a leading `**/`. Claude Code matches `claudeMdExcludes` patterns, which use glob syntax, against absolute file paths. A relative-style pattern therefore needs to begin with `**/` to match anywhere in the tree:

```json
{
  "claudeMdExcludes": [
    "**/packages/web/**"
  ]
}
```

With this in place, every CLAUDE.md file and every rules file under that package is skipped and never loads. Nothing else changes: the root CLAUDE.md still loads, and so do the files in the packages you actually work in. An organization's managed CLAUDE.md file is the exception, since a matching pattern doesn't skip it.